A sales lead knows his pricing habits by heart, quoting one margin normally and another on rush work, but he has no idea how to enter that into a configuration file. In the Claude for Manufacturing plugin, the `onboarding` skill never asks anyone to write JSON. Claude asks in plain words: "What margin do you usually quote at? And is there any customer, or any kind of job — prototypes, rush work — where it's different?"

His answer is recorded in the shape of `MFG_MARGIN_RULES`, as a `default` margin plus `by_customer` and `by_job_type` overrides. His rush-work figure would become a job-type override. If he answers with something that doesn't fit that shape, such as "depends on the job", Claude records it as he said it and adds it to the gaps list, the record of what setup still lacks.